One line remains in the checklist for a music-lesson marketplace: link the company's own encryption key, already registered and checked, to its new Claude Platform workspace. A reviewer asks what the rollback plan is.

There is no rollback. Attaching a customer-managed encryption key (CMEK) can't be undone, and if the key is deleted, Anthropic can't recover the data it protects. The Admin API attaches the key by updating the workspace, using an `org:admin` access token. In the Python SDK:

```python
import anthropic

client = anthropic.Anthropic()

workspace = client.organization.workspaces.update(
    "<workspace-id>", external_key_id="ekey_<id>"
)
print(workspace.external_key_id)
```

The workspace ID starts with `wrkspc_`, and `ekey_<id>` is the external key ID returned when the key was created. The response shows the attached key's ID in `external_key_id`. Claude Enterprise, Claude Platform on AWS, and Claude Models on Google Cloud (Anthropic managed) have separate CMEK setup steps.